**Which hosts a Claude job can reach in anthropics/claude-code**

A GitHub Actions job that calls Claude in the anthropics/claude-code repository may contact two groups of hosts: those GitHub's firewall permits by default, and those named in the repository's network allow list. Blocking everything else depends on one line, which the repository's `CLAUDE.md` says must be kept:

```yaml
mode: enforce
```

Anyone extending the list with another host is told to follow the instructions in the list file's own header. The file that holds both the hosts and the mode is `.github/egress-firewall.yaml`.